RocketReach, according to its listing in the Claude marketplace, searches 700M+ professional profiles and 60M companies. The listing names five kinds of work that this data supports: sales prospecting, lead generation, recruiting, enrichment and research. Both figures are the listing's own claims about the service, which is available to Claude users as a connector.